**What actually ships with the Referent plugin for Claude?**

One connector and four skills. The connector is itself named Referent, and it connects to mcp.referent.law, giving Claude its MCP link to a law firm's Referent workspace. The skills are billing-prep, which assembles and reviews a pre-bill before an invoice goes out; matter-brief, which gets a user up to speed on a matter; matter-intake, which runs new client and new matter intake; and time-entry, which captures billable time and writes client-ready narratives. The plugin appears in the Claude marketplace, where Referent is described as a "Legal AI Native CRM for law firms."